A consultancy maintains one shared connector for several clients. It attaches a stored key to every outgoing request. For some calls the connector gets only 404 `Not found`, although the same code succeeds elsewhere.

Not every request to Anthropic's Compliance API authenticates with an API key. The usual credential is a Compliance Access Key (`sk-ant-api01-...`) or a Console Admin API key (`sk-ant-admin01-...`) in the `x-api-key` header, but these cases differ:

- Reading a flagged message takes an access token for flagged messages, sent instead of a key.
- Claude Models on Google Cloud (Anthropic managed) uses that platform's credentials instead of a key.
- Claude Platform on AWS also uses the platform's credentials instead of a key.

The connector should choose its credential according to the call being made and the platform the client runs on.